Claude Tag's workspace search never returns messages from private Slack channels, and it isn't available when Claude is asked from a channel that includes a guest. An Owner can't lift either restriction by choosing between **All public channels** and **Only channels Claude is in**. Those values only decide which public channels search covers, and they belong to the setting called **Channels Claude can search**.